**Remote setup failures in Claude Desktop without a dedicated code**

A remote setup failure in Claude Desktop means that the SSH login worked but Claude Code couldn't be copied to the remote machine or started there. Two bracketed codes, `[CLI_UNRESPONSIVE]` and `[LINE_NOT_RUN]`, have their own steps. For any other setup failure message, check that the machine meets the remote machine requirements. If the message comes back, or if it only says to try again or ask the machine's administrator, send that administrator the full message, including its code, and Desktop's logs.